**The old vault credential for our MCP server is redundant now that a grant handles access. What's the cleanup?**

There are two parts when a `wag` credential, used for workload authorization grants (beta) in self-hosted Claude Managed Agents, replaces an earlier one. First, revoke the earlier secret at the place that issued it, and do so once nothing uses it anymore. Second, delete the old credential from the vault.

Choose deletion over archiving for that old credential, because archiving can leave a secret stored. Make sure that you're deleting the earlier credential and leaving the new `wag` credential in place.